The plugins reference of the claude-automation-recommender skill, part of the claude-code-setup plugin for Claude Code, is limited in scope. Every plugin in its tables comes from the official repository. A note at the top of the file states this limit and tells Claude how to look further: "Use web search to discover additional community plugins."